A Claude Code plugin marketplace doesn't have to be hosted on GitHub. An organization that runs its own GitLab or Bitbucket server, or uses any other git hosting service, can register a marketplace kept there by giving Claude Code the repository's URL. In the `extraKnownMarketplaces` entry, the `source` object then holds a `url` field and names `git` as its type, where a GitHub marketplace would name `github` and give a `repo`.